# Decision guide: which Claude Code install to keep on Windows

Keep one Claude Code installation per machine, since several side by side can produce version mismatches or unexpected behavior. On Windows the recommended one is the native install at `%USERPROFILE%\.local\bin\claude.exe`. Its macOS and Linux counterpart is `~/.local/bin/claude`.

Run two checks in PowerShell. The first lists every `claude` binary in PATH, the folders the shell searches for programs (`which -a claude` does this job on macOS and Linux). The second tests whether the native installer placed its binary.

```powershell
where.exe claude
Test-Path "$env:USERPROFILE\.local\bin\claude.exe"
```

| Result | Meaning | Action |
| :- | :- | :- |
| `INFO: Could not find files for the given pattern(s).` and `True` | The native install exists, but no `claude` is on PATH | Add the install folder to PATH |
| `False` | There is no native install | Install Claude Code, unless you installed it another way, such as with npm or WinGet |
| A path ending in `.local\share\claude\bin\claude.exe` | This file is part of the native install | Don't count it as a separate installation |
| Multiple installations | They can conflict | Remove the extras |

Choose the removal command by how the extra copy was installed.

For a WinGet install:

```powershell
winget uninstall Anthropic.ClaudeCode
```

For an npm global install:

```powershell
npm uninstall -g @anthropic-ai/claude-code
```

For the legacy local npm install:

```powershell
Remove-Item -Recurse -Force "$env:USERPROFILE\.claude\local"
```

On a Mac, a Homebrew install is removed with `brew uninstall --cask claude-code`, with `claude-code@latest` as the name if that cask was installed.